**What is Zoom AI Services Scribe meant to be used for, according to the Claude plugin for Zoom?**

The partner-built Zoom plugin in Anthropic's `anthropics/knowledge-work-plugins` repository includes a `scribe` reference skill, and that skill lists five high-level scenarios for Zoom AI Services Scribe, Zoom's service for turning uploaded or stored media into text:

1. On-demand transcription of a clip after a user uploads one recording.
2. Batch transcription of stored call archives in S3.
3. A webhook-driven ETL pipeline that writes transcripts to your database or search index.
4. Re-transcription of Zoom-managed recordings after you export them to your own storage.
5. Offline compliance or QA workflows that need timestamps, channel separation, and speaker hints.

Live meeting media without file uploads or batch jobs is routed to the plugin's `rtms` skill instead.